**tres-tx-story: header and stat cards**

The tres-tx-story skill in the TRES Finance plugin for Claude Code tops its transaction widget with a one-line header: a shortened hash in a monospace pill, then the chain, date, function name and a success mark.

```
[hash-pill: 0xABCD...1234]   Chain · Date · function() · ✓ success
```

Below the diagram is a three-column grid of stat cards for total sent (red), total received (green) and gas paid (orange). Values stay under 12 characters, and a sublabel shows the token breakdown when several assets are involved.